A document controller asks for a defect investigation as a file only, with just a short note in the chat. He is also logged in under a colleague's account and wonders whose name will land on the sign-off.

The `root-cause-capa` skill in Anthropic's Claude for Manufacturing plugin tells Claude to print every document it produces in the reply, in full. An extra saved copy is fine as Word or Excel, never `.txt`, but a file instead of the reply is not. The person reads the reply, and every delimited block and outbound check lives there, so "a document only on disk has been neither seen nor checked."

Records handed to another skill are treated differently: they are saved and summarised, never pasted as raw YAML. As for the sign-off, the name on an approval is asked for and never taken from the account.